`processWrapper`, a launcher on an SSH host, became subject to a different version check in Claude Desktop v18.35363.2 (2026-12-04), for third-party deployments. The launcher could now start a later Claude Code release, within 30 patches. This held only if the launcher passed the environment and every argument on.